**If I turn on refuse, Claude Desktop won't touch an unsandboxed SSH host at all, right?**

Not quite. Setting `sshHostSandboxUnavailable` to `refuse` in Claude Desktop's configuration is meant to stop Code sessions over SSH on a host where the sandbox from your policy can't start, but the check happens inside Claude Code on that host. To get there, Claude Desktop still connects to the host and installs Claude Code on it. MCP servers and `SessionStart` hooks can also run before Claude Code finds that the sandbox is unavailable and exits. A refused host therefore still gets a connection and an installation, and possibly some code running before the exit, so `refuse` doesn't keep everything on the host inside the sandbox.